`AnthropicGoogleCloud` is the Anthropic SDK client for Claude Models on Google Cloud (Anthropic managed). Several languages spell it differently:

```text
C#:   AnthropicGoogleCloudClient
Go:   googlecloud.NewClient()
Java: GoogleCloudBackend
PHP:  Anthropic\GoogleCloud\Client
Ruby: Anthropic::GoogleCloudClient
```

Each SDK's client name includes `GoogleCloud`, and Go writes it entirely in lowercase. The client comes from the Anthropic SDK for your language, which both Google Cloud offerings use.